**Which commercial-legal command fits the task**

When an issue needs sign-off, `/commercial-legal:escalation-flagger` finds the right approver through the escalation matrix and drafts the request. For a view of contracts renewing within 90 days and their cancel-by deadlines, the command is `/commercial-legal:renewal-tracker`. Checking an NDA, SaaS subscription or vendor agreement against the team's playbook uses the review command, for example:

```
/commercial-legal:review vendor-msa.pdf
```

All three belong to the Commercial Counsel plugin in Anthropic's claude-for-legal GitHub repository.